Marcus, a contractor who deploys Office tools for several public-sector customers, wants each Claude manifest to state plainly which Microsoft national cloud it targets. He asks whether he should paste in a Graph address.

In the Claude Office add-in manifest, the `graph_cloud` key takes a single enum value and never a URL. Inside the add-in, each value maps to a fixed pair of Microsoft Graph and Entra endpoints:

- `global` is for Commercial or GCC tenants; it is the default and may be omitted.
- `us-gov-high` is for GCC High; it is auto-detected and set explicitly only to pin it in the reviewed manifest.
- `us-gov-dod` is for US Gov DoD and is always required.
- `china` is for 21Vianet; it is auto-detected and set explicitly only to pin it.

The DoD value is mandatory because DoD shares an authority host with GCC High, so auto-detection picks GCC High.